**Will the last version of my artifact always have been graded? I set `max_iterations` to 5 on a Claude Managed Agents outcome and figured the final file matches the final verdict.**

Not necessarily. In Managed Agents (beta), `max_iterations` on the `user.define_outcome` event caps the iterate, grade, revise loop (default 3, maximum 20). When a `span.outcome_evaluation_end` event reports `result: "max_iterations_reached"`, the grader runs no further cycles. The agent, however, may still make one final revision, and the session becomes `idle` after that.

So the artifact can change after the last verdict, and that change gets no grading round within this outcome. The final revision is possible, not guaranteed. Wait for the session to reach `idle` before fetching deliverables, and treat the last verdict as describing the version the grader saw.